**The Backlog and Sprint Planning Screens in the Canopy Build Plan**

Canopy is a JIRA-like project management app described in `prompts/canopy/BUILD_PLAN.md`, a specification in Anthropic's GitHub repository anthropics/riv2025-long-horizon-coding-agent-demo. The repository was built for the AWS re:Invent 2025 demo and is archived and no longer maintained.

The plan calls for a view titled "Backlog". Its header holds a sprint planning button, a quick text filter, a create-issue button and a group-by dropdown with four choices: None, Epic, Assignee and Priority. Bulk actions show up once items are selected.

Active and future sprints are stacked at the top as collapsible sections. Each one shows a name that can be edited inline, a start-to-end date range, story points (estimation units) as "X of Y" completed, an issue count, and the actions "Start Sprint" / "Complete Sprint". Every unscheduled issue sits in the Backlog section. Dragging an issue up or down there changes its place in the priority order, and dragging it into a sprint section plans it.

An issue appears as a row at least 40px high. The row carries a bulk-select checkbox, a type icon colored by type, a clickable key such as "CAN-123", a truncated summary, a story points badge if set, a priority icon, up to 2 visible label pills followed by "+N more", a 24px assignee avatar, and a due date, if set, that is colored when overdue. A six-dot drag handle appears on hover.

The sprint planning view puts the backlog on the left and the sprint on the right, with a resizable divider between them, or uses tabs on smaller screens. A dropdown selects the sprint to plan, a "Create Sprint" button is provided, and the sprint's details (name, dates and goal) are shown with inline editing of the sprint.